**Why a tunnel dashboard stops at 20 rows**

Fatima maintains an internal dashboard at a retail chain. Her organization has about 60 MCP tunnels, yet the dashboard shows exactly 20 every time.

The dashboard makes one call to `GET /v1/organizations/tunnels` on the Anthropic Admin API without a page size. The optional `limit` query parameter sets the maximum number of tunnels in a single page. Its default is 20, its minimum is 1 and its maximum is 1000. A value of 100 covers her 60 tunnels in one response:

```bash
curl "https://api.anthropic.com/v1/organizations/tunnels?limit=100" \
    -H 'anthropic-version: 2026-10-21' \
    -H 'anthropic-beta: mcp-tunnels-2026-05-19' \
    -H "Authorization: Bearer $ANTHROPIC_API_KEY"
```

Tunnels beyond the limit arrive on later pages, reached through the `next_page` cursor. Because this endpoint is deprecated and will be removed after a migration window, Fatima's fix is temporary; the replacement is `/v1/tunnels` on the Claude API.